To find out where a given Claude model runs, the backend engineer of a hiking-route planner wrote a script that fires a test message at one Google Cloud location after another and notes which ones answer.

The guesswork isn't needed. Claude Models on Google Cloud (Google managed) offers a different set of Claude models depending on the region, and Google Cloud publishes the lineup in two places:

1. Model Garden, at https://cloud.google.com/model-garden, where a search for "Claude" shows what a region offers.
2. The Anthropic Claude models on Agent Platform page in Google Cloud's documentation.

One rule narrows the check in advance. Regional endpoints, which send requests only to a single named region such as `"europe-west1"`, serve Claude Sonnet 4.6 and earlier models only. A newer model such as Claude Sonnet 5.6 is reached through the global endpoint or a multi-region endpoint (`"us"` or `"eu"`).